**Worked example: planning three Claude features for a support team**

An online community has a support team with three problems. Incoming tickets pile up unsorted, members ask questions that a chatbot could handle, and posts on the forum need filtering. The lead developer maps each problem to one of Anthropic's production guides for Claude and then chooses how to build.

**Step 1: the unsorted tickets.** Claude can classify customer support tickets and route them at scale. The developer assigns Anthropic's ticket routing guide, which collects best practices for that work, to the engineer who owns the ticket queue.

**Step 2: the member questions.** This problem calls for a conversational feature. Claude can power intelligent, context-aware chatbots that improve customer support interactions, and Anthropic's customer support agent guide is devoted to building them.

**Step 3: the forum posts.** Content filtering and general content moderation are also tasks that Claude can perform. The relevant techniques and best practices are in Anthropic's content moderation guide.

**Step 4: the build path.** Claude offers three build paths, namely the Messages API, the Claude Agent SDK, and Claude Managed Agents, which differ in the control a developer retains and the share of implementation offloaded to Anthropic. This team already runs its own infrastructure and wants as much control as possible over its support chatbot. The developer selects the Messages API, the path with the most control, and accepts what comes with it: the team will write the agent loop itself and run the agent's tools on infrastructure that it operates.